An error rate > 1% or conversion < 5% is an example of a metric crossing a critical line, upward or downward, and that calls for a threshold alert. A decline that persists across multiple days or weeks is caught by a trend alert, while a significant departure from the expected range is caught by an anomaly alert. These three alert types, intended for metrics needing immediate attention, are set out in the metrics-review skill of Anthropic's product-management plugin.